**`AgentToolContext` root lists bind the file tools only**

`AgentToolContext`, the execution context for tool calls on a self-hosted Claude Managed Agents (beta) worker, has two directory options in the Python, TypeScript and Go SDKs: `allowed_roots` (TypeScript: `allowedRoots`; Go: `AllowedRoots`) and `read_only_roots` (TypeScript: `readOnlyRoots`; Go: `ReadOnlyRoots`). Both act as guardrails for the file tools, which are `read`, `write`, `edit`, `glob` and `grep`. Neither one makes a sandbox. A command that the agent runs through `bash` is not constrained by either list, so setting them does not isolate the agent.